Imagine Claude Sonnet 5.5, asked in the prompt for JSON, sketches `{"total": 40}`, reconsiders, and finishes with `{"total": 42}`. Such drafts appear occasionally, and code that cuts from the opening `{` to the closing `}` would swallow the two objects together. A safer routine keeps only the final parsed value, verifies the expected fields and allows a single retry when they're missing. Testing found nearly all responses usable this way with no accuracy change. The routine is parsing the last JSON value.